A ski resort publishes webcam stills of its slopes online, and a developer wants a short written summary of each view for the morning report. The first draft downloads every still, encodes it and sends the resulting string to Claude. Because the stills are already hosted, a URL image source removes those steps: the request names the address and carries no image bytes. With the Anthropic Python SDK, where `image_url` holds the still's address:

```python
client = anthropic.Anthropic()
message = client.messages.create(
    model="claude-opus-5-6",
    max_tokens=1024,
    messages=[{"role": "user", "content": [
        {"type": "image", "source": {"type": "url", "url": image_url}},
        {"type": "text", "text": "Describe this image."},
    ]}],
)
```

The `source` object here needs only `type` and `url`. URL sources are not offered on Amazon Bedrock or Claude Models on Google Cloud (Google managed), so a deployment on either of those would keep the base64 step.